Chained builder calls are how a Java ticket-sales assistant for a theater has always created the messages it sends to Claude. Under v3 of the Java SDK, the upgrade for API version `2026-10-21`, the compiler reports that the method is missing.

`MessageParam` was one class with a `role` and a `content` in v2. In v3 it is a union of `UserMessageParam`, `AssistantMessageParam`, and `SystemMessageParam`, and both `MessageParam.builder()` and `toBuilder()` were removed. Use the factory method for the role: `ofUser`, `ofAssistant`, or `ofSystem`.

```java
// v2
MessageParam message = MessageParam.builder()
    .role(MessageParam.Role.USER)
    .content("Any balcony seats left?")
    .build();

// v3
MessageParam message = MessageParam.ofUser("Any balcony seats left?");
```

References to the nested `MessageParam.Content` become the top-level `MessageContentParam`. `BetaMessageParam` is split the same way, into classes with the same names and a `Beta` prefix.